Policy-starter, a skill in the ai-governance-legal plugin of Anthropic's claude-for-legal repository, opens its scope interview with a checklist of ten candidate sections for an AI usage policy. In order, they are: (1) Scope, (2) Permitted and prohibited uses, (3) Approval and review, (4) Disclosure, (5) Data handling, (6) Training and certification, (7) Incidents and reporting, (8) Enforcement, (9) Review cadence and ownership, and (10) Glossary. The user selects from these, and Claude is instructed to draft only the chosen ones.